`evaluated_at`, like other times in a Security posture response from Claude Platform's Compliance API, comes in one of two precisions. It may have six fractional digits, as in `2027-02-09T09:00:02.417305Z`, or it may have none. Because the length varies, comparisons should use parsed time values and not the raw strings. In Python, for two parsed responses `first` and `second`:

```python
from datetime import datetime

def parse(t):
    return datetime.fromisoformat(t.replace("Z", "+00:00"))

is_later = parse(second["evaluated_at"]) > parse(first["evaluated_at"])
```